**Q: My show is audio-only. Can the Descript plugin for Claude still pull social clips from it, or does that need video?**

It can work with audio-only shows. The piece of the Descript plugin that handles this is create-clips, which picks out the best moments of a long podcast, interview, or livestream. According to the Claude marketplace listing, it turns those moments into captioned TikToks, Reels, and YouTube Shorts, or into audiograms for audio-only podcasts. Audiograms are therefore the output meant for a show like yours. The listing says create-clips is intended for requests such as "clip this episode," so a short instruction of that kind in Claude matches what it is built for.